**I thought strict tool use guaranteed valid input, so why did Claude Opus 5.6 stop with `schema_enforcement_failed`? Can I salvage what came back?**

Don't salvage it. The stop reason `schema_enforcement_failed` tells you that the response didn't match your schema. Such mismatches are rare, and they can occur with both strict tool use and structured outputs on Claude Opus 5.6. Throw the response away and send the request again, with a cap on the number of retries. An unbounded loop is a bad idea, because a retry might not help when the schema requires a value that the source text lacks.

Platform matters here. Amazon Bedrock reports the same mismatch as an error, so Bedrock code won't see this stop reason and has to deal with the failure in its error handling.